**After updating the Anthropic Terraform provider, `terraform plan` stops on an argument I've always set as a string. What changed, and is fixing that error enough?**

The provider release noted on December 15, 2026 included breaking changes: some arguments and attributes became objects. Setting one of them as a string stops `terraform plan`, which matches what you see.

Fixing that error isn't enough, because a second case is silent. Comparing one of these arguments or attributes with a string gives no error, and it can make Terraform change, destroy, or create resources. Search your configuration for string comparisons against the affected values, and read the plan carefully before applying it. The changelog in the `anthropics/terraform-provider-anthropic` GitHub repository has the full list and the steps.